**Q: What's Anthropic's "field guide" to Claude Fable 5 about?**

"A field guide to Claude Fable 5: Finding your unknowns" is an article published on claude.com on July 6, 2026, filed under the Claude Code product. Its author presented working with Claude Fable 5 as "an iterative process of discovering my unknowns before, during, and after implementation." Unknowns, in the article's sense, are the gaps between what you give Claude (prompts, skills, context) and the real constraints of the work. The piece is a first-person account, and it goes on to detail the patterns the author uses to uncover those gaps at each of the three stages.